`invalid_request_error`, returned with HTTP 400, is how the Claude API refuses a tool search request that it can't process. Tool search is a server-side tool that lets Claude find and load deferred tools on demand. Two request problems trigger this error: every tool is marked `defer_loading: true`, or a `tool_reference` (a pointer to a discovered tool) names a tool with no definition in `tools`. The error doesn't cover searches that start and then fail. Those come back with HTTP 200 and carry their error inside the `tool_search_tool_result` block.